**Q: I split my day between Microsoft 365 and design work, and I rarely open the chat website. Is Claude Fable limited to the website?**

It isn't. With a paid Claude plan (Pro, Max, Ultra, Team, or Enterprise), Claude Fable models (Fable 5.2, 5.1, and 5) can be accessed in eight places:

- Claude on the web
- Claude Mobile
- Claude Desktop
- Claude Cowork
- Claude Code
- Claude Design
- Claude for Microsoft 365
- Claude Tag

Claude for Microsoft 365 and Claude Design are the two that match your day. A couple of the others have version requirements: Cowork needs the latest Claude Desktop, and Claude Code has a minimum version for each Fable model. On Team and Enterprise plans, an owner also controls which models are available.